# Design note: showing subagent activity in a Managed Agents console

**Goal.** Build a view of a Claude Managed Agents session that shows who sent each agent-to-agent message and lets an operator answer a subagent's permission requests. The data comes from the Claude API's beta List Events endpoint, `GET /v1/sessions/{session_id}/events`.

**Decision 1: treat the two message events as different things.** `agent.thread_message_received` records delivery; it is written to the input stream of the target thread when the message arrives. `agent.thread_message_sent` exists for observability and is emitted to the output stream of the sender at send time. The `content` array on either one may contain text, image, document or redacted blocks, so the renderer handles all four kinds.

**Decision 2: label senders by name, and key them by thread ID.** A received event always has `from_session_thread_id`, the sending thread's public `sthr_` ID. Its `from_agent_name` is optional and holds the name of the callable agent that sent the message. The name is absent for messages from the primary agent, so the view prints "primary agent" in that case.

**Decision 3: use `session_thread_id` for display only.** An `agent.tool_use` event marks a call to a built-in agent tool. If its `session_thread_id` is set, the event was cross-posted from a subagent's thread to bring that subagent's permission request onto the primary thread's stream. A thread's own events leave the field empty. The console shows the value as a badge on the request. It does not include the value in the reply, because the server routes a `user.tool_confirmation` or `user.tool_result` by `tool_use_id`.